For a customs-paperwork helper at a freight forwarder, a TypeScript developer wants the running conversation condensed automatically once it gets large. Their first draft names a beta on the tool runner, adds nothing else, and pencils in 30,000 tokens as the future cutoff.

Two corrections are needed. Server-side compaction, where the Claude API summarizes the conversation without an extra client request, is turned on for a token threshold with two options together: `betas` and `context_management`. And 30,000 is too low, since the trigger threshold must be at least 50,000 tokens.

```typescript
const runner = client.beta.messages.toolRunner({
  // ...
  betas: ["compact-2026-01-12"],
  context_management: {
    edits: [{ type: "compact_20260112", trigger: { type: "input_tokens", value: 100_000 } }]
  }
});
```

Here compaction is triggered at 100,000 input tokens. In the TypeScript SDK for API version `2026-10-21`, this setup replaces the removed `compactionControl` option.